**Shortest working PHP snippet to push a local .txt to Claude and get back an ID?**

Open the file, wrap the handle in `FileParam::fromResource()`, and hand it to the Files API through `$client->files->upload()`:

```php
use Anthropic\Core\FileParam;

$file = $client->files->upload(
    file: FileParam::fromResource(fopen('upload_me.txt', 'r'), contentType: 'text/plain'),
);
echo $file->id;
```

`FileParam` is the Anthropic PHP SDK's wrapper for upload data and is imported from `Anthropic\Core\FileParam`. The `contentType` argument labels the upload, here as `text/plain`. The call returns an object whose `$file->id` identifies the uploaded file, and that ID is the value you later put in a message. The Files API is out of beta, so no beta header is needed, but `$client->files` requires SDK 0.43.0 or later.